**Claude Mythos 5.2, AWS, responses too long for one request. Where do I deploy?**

Amazon Bedrock (bedrock-runtime) is the single AWS option listed for that combination. The feature you want is Resumable Messages, a beta in which the API pauses a long turn, returns a resumption token and lets Claude continue in a later request.

On bedrock-runtime it works through InvokeModel only, so Converse is out, and it isn't available in AWS GovCloud. The other two AWS options don't help here. Amazon Bedrock lists Claude Mythos 5.1 and Claude Mythos 5 for the beta but not Claude Mythos 5.2, and Claude Platform on AWS lists no Claude Mythos model.